Some organizations on Claude Platform reject `ant auth login --profile admin --admin`, and an administrator there can still get an Admin API access token, one that manages the organization but is unable to call Claude. The sign that this route applies is the error text `This organization doesn't allow signing in without an API key`. In that case, repeat the `ant` CLI sign-in and token export, dropping `--admin` and passing the scope directly:

```bash
ant auth login --profile admin --scope "org:admin"
```